Amara is the on-call site reliability engineer at a logistics firm. She learns that the hosts running the firm's Claude Code cloud sessions are in trouble only when a developer messages her, and she has been logging in to check processes manually.

Those hosts belong to a Claude Code self-hosted environment, which executes cloud sessions on the organization's own infrastructure through programs called runners. It is in public beta on Team and Enterprise plans and off by default. Self-hosted environments provide metrics and a health endpoint, which give Amara something to monitor in place of her manual checks.

Configuration works through CLI flags and environment variables. For example, the runner's `--agent-proxy-url` flag points it at a self-hosted Agent Proxy, and the runner honors `HTTPS_PROXY` and `NO_PROXY` for a corporate egress proxy when they are set in its process environment. Anthropic's reference lists every flag, variable, and metric.